**Q: The Common Room weekly-brief command only ever covers the coming week, right? I'd like to prep for a different stretch of days.**

No, the next 7 days is only the default. The weekly-brief command in the partner-built Common Room plugin, part of Anthropic's knowledge-work-plugins repository, takes an optional date range as its argument. Its argument hint reads:

```
argument-hint: [date range, defaults to next 7 days]
```

Whatever range you supply is passed in through `$ARGUMENTS`, the placeholder for the command's argument. The instructions tell Claude to retrieve external customer-facing meetings "scheduled for the next 7 days (or the date range specified in "$ARGUMENTS")". Give a range and the briefing covers those dates. Leave it out and the briefing covers the next 7 days.